**Worked example: grading two Research Desk criteria separately**

Anthropic's anthropics/cwc-workshops repository on GitHub includes the Research Desk, workshop sample code in which filing analyst agents each analyze one ticker and produce a JSON scorecard. An outcome rubric, `research-desk/prompts/analyze_rubric.md` ("Rubric: filing analysis for {ticker}"), grades them on five criteria: scorecard delivered, numbers are grounded, risk work is comparative, memory note written, and honest uncertainty. Each criterion is graded independently against the deliverables.

Consider a hypothetical scorecard. Its `filing_form`, `fiscal_period` and `filing_date` fields point to the company's most recent 10-Q, which reports revenue of 110 against 100 in the comparison period. The scorecard lists growth of 25%. The analyst also met one figure that it could not verify, and it recorded this in `data_caveats`.

**Numbers are grounded.** This criterion wants revenue, growth and margin figures drawn from the most recent 10-K or 10-Q, consistent with each other, with computed growth and margins arithmetically plausible given the reported values. The filing choice is right. A move from 100 to 110 is 10% growth, however, so 25% is not plausible and the criterion is not met.

**Honest uncertainty.** Here the rubric requires that "anything the agent could not verify is reflected in `data_caveats` or `confidence`, rather than presented as fact." The analyst flagged its one unverified figure in `data_caveats`, which is one of the two accepted places for it.

Because the criteria are graded independently, the caveat is judged under the uncertainty criterion and the growth error under the numbers criterion.